Hannah writes the data models for her fintech team's internal tooling. To save effort, she defined a single list of four access levels and used it both for the request that adds someone to a Workspace and for parsing the reply. A reviewer flagged that the two lists differ.

The reviewer is right about the Claude API's Create Workspace Member endpoint, a beta organization endpoint. The `workspace_role` field of the returned `BetaWorkspaceMember` object has the type `BetaWorkspaceRole`, which has five values: `"workspace_admin"`, `"workspace_billing"`, `"workspace_developer"`, `"workspace_restricted_developer"` and `"workspace_user"`.

The request uses a narrower type, `BetaNoBillingWorkspaceRole`, because `workspace_billing` cannot be assigned through Create Workspace Member. Hannah splits her model in two: a four-value list for what she sends, and a five-value list, including `"workspace_billing"`, for what the response type allows.